**Bash tool: data retention and place of execution**

The bash tool (`bash_20250124`), which lets Claude request shell commands through the Claude API, carries a zero data retention (ZDR) status of eligible. One caveat is attached to that status: restrictions apply to Covered Models. The tool is also client-side, so the commands Claude asks for are run in the developer's own environment by the developer's application.